`spire-agent api fetch jwt` doubles as a token source for SPIFFE workloads written in languages other than Python and Go. Use it, or the runtime's SPIFFE Workload API client, to obtain the JWT-SVID (the workload's signed identity token) and write the token to a file. Then set `ANTHROPIC_IDENTITY_TOKEN_FILE` to the file's path. From that point the Anthropic SDK behaves as it does with spiffe-helper: it reads the file on every token exchange to authenticate to the Claude API.